`web_fetch.url_sources.client_tool_results.only.tools` names the custom tools whose results contribute URLs that the `web_fetch` tool may fetch. It is part of the Anthropic Terraform provider's `anthropic_beta_bedrock_agent` resource, which manages a Managed Agents agent on Amazon Bedrock. The list holds between 1 and 128 entries, and each has a different name. An empty list is rejected, so "none" is used to allow no tool's results. The two tool names below are placeholders.

```terraform
client_tool_results = {
  only = {
    tools = [{ name = "lookup_docs" }, { name = "find_links" }]
  }
}
```